The User sign-ins (non-interactive) tab, under Sign-in logs in the Microsoft Entra admin center, is where an admin finds the Conditional Access policy that blocks Claude's Microsoft 365 connector. Filter the tab by the affected member, open the failed entry, and select its Conditional Access tab, which names the policy that blocked the request. The interactive tab is rarely useful for this, because it holds the member's own sign-in, which usually shows as successful.